A product designer is sketching the answer screen for a gardening app that responds from a set of planting guides. Long quotes under every reply clutter the page, yet users say they want proof that the advice comes from the guides.

Citation data from the Claude API supports a lighter design. When citations are enabled on a document block (`"citations": {"enabled": True}` in Python), Claude's response carries structured information for each claim, including the supporting `cited_text` and the `document_title`. Developers can build interactive elements on that data, such as small citation markers that users hover over to see exactly where information came from. Gardeners using the app then see that Claude's answers are grounded in actual source material, can verify them by checking the original guide, and can understand the context around each cited piece.